The Agent Skill names `formatting-sales-reports`, `querying-pipeline-data` and `updating-crm-records` share a visible pattern. If another department named its Skills in an unrelated style, the company's collection would lose that uniformity. An enterprise deploying Agent Skills at scale should settle the matter for all teams at once by adopting one consistent naming convention and using it across the whole organization.